`allowed_callers` is an optional array on the web search, web fetch and tool search tool definitions in the `tools` parameter of the Claude Messages API. Each element is one of four strings: `"direct"`, `"code_execution_20250825"`, `"code_execution_20260120"` or `"code_execution_20260521"`. Being an array, it can hold more than one of these values.

```json
{
  "type": "web_search_20260318",
  "name": "web_search",
  "allowed_callers": ["direct", "code_execution_20260521"]
}
```